# Worked example: a follow-up question with the Claude Messages API in TypeScript

Alice tells an assistant her name, gets a greeting, and then asks, "What's my name?" How does the application build the second request?

Start from the fact that the Claude Messages API is stateless. A request containing only the latest question gives the model no record of the earlier exchange. Unless the application uses a message thread, it has to send the full conversation history each time. The second request therefore contains three entries: Alice's introduction, the assistant's greeting and the new question.

With the TypeScript SDK (`@anthropic-ai/sdk`), the history is an array of `Anthropic.MessageParam`:

```typescript
import Anthropic from "@anthropic-ai/sdk";

const client = new Anthropic();

const messages: Anthropic.MessageParam[] = [
  { role: "user", content: "My name is Alice." },
  { role: "assistant", content: "Hello Alice! Nice to meet you." },
  { role: "user", content: "What's my name?" },
];

const response = await client.messages.create({
  model: "claude-opus-5-6",
  max_tokens: 16000,
  messages: messages,
});
```

Two rules govern the shape of that array. Its first entry must have the role `user`, which Alice's introduction satisfies. Strict alternation is not required after that. Suppose Alice sends two lines in a row before any reply:

```typescript
const twoLines: Anthropic.MessageParam[] = [
  { role: "user", content: "My name is Alice." },
  { role: "user", content: "What's my name?" },
];
```

This array is valid. The API accepts consecutive messages with the same role and combines them into a single turn, so the application does not need to merge the two entries itself.